Brand.ai's two co-founders explained in Anthropic's case study why they see static brand guidelines as inadequate. Michael Carter said, "Today's brands exist as a massive mosaic of digital touch points, different narratives, and experiences that can't be contained in a static guideline document." Chelsey Susin Kantor described the effect on marketing teams: lacking time to do better, they end up with a culture of "it's good enough" and are trapped managing brand compliance instead of growing their brands. Brand.ai's platform is built on Claude.